Nadia added support for unattended, machine-to-machine sign-in to her team's Model Context Protocol (MCP) server. A colleague then connects with his usual MCP client and reports that nothing has changed. Nadia had expected every client to pick up the new method automatically.

MCP authorization extensions do not work that way. Both of them, OAuth Client Credentials (the machine-to-machine one Nadia added) and Enterprise-Managed Authorization (access through an organization's identity provider), require explicit support from the MCP client, and they are never active by default. Support also varies from one client to another. Nadia's next step is to look up her colleague's client in the MCP client matrix, which gives a full breakdown of extension support, and to use a client that supports OAuth Client Credentials for the connections that depend on it.